A `tool_use` stop from the Claude Messages API can arrive before a server tool has run. If Claude directly calls a server tool (one the API runs, such as web search) and a client tool (one your code runs) in the same group of parallel tool calls, the API holds the server tool back so that you can run the client tools first. The response then looks like this:

```json
{
  "stop_reason": "tool_use",
  "content": [
    {
      "type": "server_tool_use",
      "id": "srvtoolu_01HxbWnMRmbWyMfUtJKC45rA",
      "name": "web_search",
      "input": { "query": "example article" }
    },
    {
      "type": "tool_use",
      "id": "toolu_01PjgRJLbXrXEMZwDNYLnBqk",
      "name": "run_command",
      "input": { "command": "uname -a" }
    }
  ]
}
```